A question about a market metric such as price, TVL (total value locked), fees or revenue can be answered in Claude with Blockworks data. So can a question about a governance proposal, a token unlock, a fund, an exchange, a protocol or a crypto asset. In the Blockworks plugin from the Claude plugin marketplace, the part intended for use when a user raises any of these subjects is named `crypto-research`.